**Trail reports full of maps and snowfall charts**

A ski patrol training app is built around PDF reports in which much of the information sits in charts, tables and photos. Trainees ask questions about the reports, and instructors want to confirm each answer against the original wording.

Two document features of Claude Platform fit together here. With PDF support, you send the PDFs to Claude, and it can read the text, pictures, charts and tables in them. A question about a snowfall chart is therefore within reach, as is one about a paragraph.

Citations handles the checking. With this feature, Claude's answers about your documents cite the exact passages that support each claim. An instructor reviewing a trainee's session can follow a claim to the passage behind it instead of searching through the whole report.